Priya, a front-end developer at a small tutoring company, has spent an afternoon trying to get a Zoom meeting to run inside her company's web page. It fails, and she is about to start stepping through the code line by line.

A shorter first move exists. The Zoom plugin in Anthropic's knowledge-work-plugins GitHub repository, under `partner-built/zoom-plugin`, ships a file called `RUNBOOK.md` titled "Meeting SDK Web Client View 5-Minute Preflight Runbook". Its instruction is "Use this before deep debugging." It sits at this path:

```
partner-built/zoom-plugin/skills/meeting-sdk/web/client-view/RUNBOOK.md
```

The runbook walks through the integration surface, credentials, lifecycle order, event and state handling, cleanup and upgrade posture, quick probes and a fast decision tree. Priya works through those checks for her Zoom Meeting SDK Web Client View integration first, and only afterward opens the debugger.